**Worked example: reconciliation as a first process**

Suppose a team follows Anthropic's guide "The AI investment firm" and has to choose where to begin with Claude. The guide advises starting with a single process that the team already measures, and it lists reconciliation as a common first choice, alongside the month-end close and the earnings-night model update. The team picks reconciliation.

Its first task is the baseline. The team writes down how long reconciliation takes today and how often the result is right.

Next come the eval and the skill. For the eval, the team builds a test set from its own real reconciliation work. For the skill, the colleagues who are best at reconciliation write down how they do it.

The team then gives Claude access to the systems that reconciliation touches. At the same step it names an owner for three things: the skill, the eval and the results.

One of the guide's controls applies directly to this process. Reconciliation is an exact calculation, in the same group as limit checks and fee calculations, and the guide says such calculations run as deterministic code that can be tested and audited. The reconciliation itself is therefore performed by code. Claude writes that code and the tests for it, and when the code flags something, Claude explains what was flagged.